**Q: I assumed chartkit in the claude-tag-data-viz graphing skill was a chart generator, where Claude picks a type and the library draws it. Is that how it works?**

No. Under the graphing skill in Anthropic's claude-tag-data-viz plugin, Claude writes the plotting code itself. The skill opens with the instruction "You write the plotting code." Chartkit, the helper kit shipped with the skill, covers only the parts that should stay the same from one chart to the next: typography, deriving colors from the background, the title and caption frame, and packaging HTML so that it works offline. Every other decision about the chart is left to Claude's judgement applied to the data in front of it.